When a Google Cloud deployment of Claude can trace Messages API requests on all models but has no listed tracing for Managed Agents sessions, it is the Google managed offering. The traces in question use OpenTelemetry, a vendor-neutral standard for recording requests through a system. The full name of the platform with this Messages API-only listing for OpenTelemetry tracing is Claude Models on Google Cloud (Google managed).